**Decision guide: where does each loss of reasoning go in the report?**

During a preserved-thinking migration on the Claude API (for models such as Claude Mythos 5.2 or Opus 5.5+), you will find several ways that earlier `thinking` blocks stop being usable. The report has a different home for each kind.

*Can the edit be made append-only?* An append-only form adds new content and leaves everything already sent untouched. If one exists, the cause gets its own diff under Changes. Diffs are numbered in the order they are applied, each shows the share of conversations breaking before and after, and each carries one of three tags: *applied and measured*, *proposed*, or *needs an eval*.

*Does the append-only form depend on a beta?* Two betas decide this. Defining a tool inside a message needs `inline-tools-2026-09-15`. On-demand compaction, one of the server-side compaction and context-management shapes that the check honours, uses `compact-2026-09-04`. Without the first, a same-name tool definition change has no natural append-only form. Without the second, the same is true of keep-tail or background compaction.

*Is there no such form for you?* List the cause as "measured and decided". Write down what you measured, what keeping the edit costs, and which setting you chose, `"error"` or `"drop_block"`. That record saves the next person from reopening the question.

*Is the cause a model switch?* A conversation sent to a model that cannot read its earlier thinking produces `model_binding_mismatch`, which comes from a model check separate from the prefix check. Report it under "Reasoning lost by routing", naming the conversations, the turns affected, and the routing decision you recommend.